An online fitness studio holds its classes on Zoom. Dana, who maintains the studio's booking app, already receives notifications from Zoom but has not decided what her code should do with each one.

The partner-built Zoom plugin for Claude, in the anthropics/knowledge-work-plugins repository, pairs every webhook event with an action in its meeting-details-with-events guide. When `meeting.started` arrives, the app updates the status and notifies users, which for Dana means marking the class live and telling members. On `meeting.participant_joined`, it tracks attendance. On `meeting.participant_left`, it logs the departure time. When `meeting.ended` arrives, it finalizes records and triggers post-processing. Following this mapping, Dana writes one handler per event, so a class has a status, an attendance list, departure times and a closed record by the time it finishes.